At a veterinary clinic's front desk, Claude has asked the booking software how many appointments remain open on Tuesday. The Go code has counted them, and the developer has begun assembling a reply structure by hand without knowing how to tie the number to Claude's request.

The Claude Go SDK builds that structure. `anthropic.NewToolResultBlock(toolUseID, content, isError)` creates a `tool_result` block, which carries a tool's output back to Claude, and returns it as a `ContentBlockParamUnion`. The first argument is the `tool_use_id`, found in `block.ID` on the content block that holds the tool call. The second is the output, and the third says whether the result is an error.

```go
result := fmt.Sprintf("%d", openSlots)
toolResults = append(toolResults,
    anthropic.NewToolResultBlock(block.ID, result, false))
```

In a manual tool-use loop on the Claude Messages API, `toolResults` is a `[]anthropic.ContentBlockParamUnion` that goes back in a user message.